A helpdesk technician named Wen moved an analyst from the contractors group to the staff group in the company's identity provider (IdP). The analyst, who had Claude Code open through the Claude apps gateway, was still blocked from tools that staff may use and asked how long to wait.

A group change arrives in two stages. The gateway chooses a policy from the `groups` claim in the user's token, so the matching policy changes at the next silent refresh of the session. That refresh happens within `session.ttl_hours`, a setting in the `session` section of `gateway.yaml`, which covers the secret and lifetime of the gateway's bearer tokens. After the refresh, a Claude Code session that is already running gets the new policy's permission rules on its next managed-settings poll, up to an hour later.

Wen can estimate the longest wait as `session.ttl_hours` plus one hour. Claude Desktop follows its own schedule.